A CI job that reads the agents list from the Anthropic CLI (`ant`) has to pick an output format that its parser can rely on. YAML carries a version risk here: for lists and streams, that output becomes a single YAML list in `ant` 2.17.0. The format recommended for scripts reading either kind of output is JSON Lines, selected with `--format jsonl`:

```sh
ant beta:agents list --format jsonl > agents.jsonl
```